A developer of a recipe-planning app streams responses from the Claude API. Claude fills a `save_meal_plan` tool with a month of meals, yet the big parameter shows up only after a long silence. The developer suspects a proxy is holding data back.

The pause is the default behavior. The tool definition omits the optional `eager_input_streaming` field, and an omitted field means standard buffered streaming. In that mode the API buffers and validates each parameter value before streaming it back, so nothing arrives for a large parameter until Claude has finished generating it. One exception exists: a request that sends the `fine-grained-tool-streaming-2025-05-14` beta header gets unbuffered delivery for tools that leave the field unset.

To see the plan as it is written, the developer sets `eager_input_streaming` to `true` on `save_meal_plan`. That enables fine-grained tool streaming for the tool, which delivers input without server-side buffering or validation.